A warehouse inventory assistant was tuned on Claude Opus 4.7, and its maintainer worries that newer releases have pushed the whole 4-series out of the recommended set. She is about to schedule an emergency rewrite. That is unnecessary on status grounds: three Opus 4-series models are among the Claude API's current models, and all are Active. They are Claude Opus 4.8 (`claude-opus-4-8`), Claude Opus 4.7 (`claude-opus-4-7`) and Claude Opus 4.6 (`claude-opus-4-6`), each with a 1M-token context window and 128K max output tokens.

She can keep `claude-opus-4-7` or test `claude-opus-4-8` under the same limits. The Models API reports those limits live through a Python SDK `client`:

```python
m = client.models.retrieve("claude-opus-4-8")
m.display_name       # "Claude Opus 4.8"
m.max_input_tokens   # 1000000
m.max_tokens         # 128000
```